Owen has just finished adding interactive UI support to his company's Model Context Protocol (MCP) host. He has tried it against two sample apps by hand, but he wants a firmer way to tell whether his host meets the standard, plus written guidance for the integration.

Both needs fall under the MCP Apps Working Group, which maintains MCP Apps, the official extension for interactive user interfaces over MCP. Conformance is in its scope: compatibility tests, app validation, and defining what apps and hosts must each satisfy to conform. Documentation is in scope too, covering API references, authoring guidance, host integration guidance, starter resources and examples. Owen should look to the group's host integration guidance for his side and its conformance requirements for hosts, while app builders on his team would use the authoring guidance and app validation work.